A housing economist is drafting a note on one metro area. She wants to cover where home prices stand, where they may go, and what is happening with homes for sale and for rent. Cotality's MCP server in the Claude marketplace has five tools with the `pr-` prefix whose names cover this ground:

```
pr-get_home_price_index
pr-get_home_price_index_forecast
pr-get_listing_trends
pr-get_market_trends
pr-get_rental_trends
```

Two of them concern the home price index, one for the index and one for its forecast. The other three are trend tools, for listings, the market and rentals. Cotality's listing gives checking home price trends and forecasts for a given market as an example of what the server does in Claude, which is close to the economist's task.